The `env` key in Claude Code's project and local settings had fewer restrictions in earlier versions. Before v2.1.251, it could set the variables that choose where Claude Code writes its files, such as `CLAUDE_CONFIG_DIR`, and those that export session content, such as `OTEL_LOG_RAW_API_BODIES`. `HOME` and `XDG_CONFIG_HOME` were the exceptions and couldn't be set. Before v2.1.290, it could also set the dialog timer variables and `CLAUDE_CODE_DISABLE_ATTACHMENTS`, which turns off attachment processing.